Report is the fifth and last step of `/claude-api preserved-thinking-migration`, the subcommand of Claude Code's `claude-api` skill that repairs history edits which invalidate Claude API `thinking` blocks. It summarizes three things: each cause, the change made for that cause, and the counts before and after. A further comparison depends on the project having an eval. Where one exists, the skill compares scores and token usage with dropped `thinking` blocks and without them.